**Question:** Odd one: our MCP server's spans join the trace when the caller is Python, but not when the caller is TypeScript. Same server, both using the Anthropic SDK. Why?

**Answer:** The difference lies in the MCP client library. During an MCP tool call, the Anthropic SDK's tool span is the current OpenTelemetry span. For the server to attach its spans beneath it, the client must pass the trace context in `_meta`, and the server must read it. Two libraries send it: the Python `mcp` package from version 2.0, and the C# `ModelContextProtocol` package. The MCP SDKs for TypeScript, Go, Java, Ruby, and PHP don't send it on their own, which matches what you're seeing.